Beyond revenue, the report has to spell out five further sets of forecast inputs. Tax rate assumptions are one, and capital expenditure (CapEx) as a justified percentage of sales is another. Days sales outstanding (DSO), days inventory outstanding (DIO) and days payable outstanding (DPO) are given as specific day counts for working capital. R&D, S&M and G&A operating expenses are expressed as a percentage of revenue, and gross margin evolution comes with its drivers and a bridge. The initiating-coverage skill in anthropics/financial-services collects these under "Other Key Assumptions" within Projection Assumptions.